The session event stream in Claude Managed Agents (beta), `GET /v1/sessions/{id}/events/stream`, is a live-only feed over Server-Sent Events. On connecting, a client receives no snapshot of the session's current state and no replay of earlier events; delivery covers events from the connection onward. Reading what came before takes a different endpoint, `GET /v1/sessions/{id}/events`, which returns the session's full history as a paginated list. A client that needs both past and future events uses the two endpoints together.